Years spent on comparable work, experience with specific systems or equipment, the scale a person has handled, and supervisory experience (when the role involves supervising) are the kinds of qualifications that differentiate one applicant from another. In Anthropic's Small Business plugin, the hiring-screener skill lists them as examples of should-have criteria, the weighted and scored rubric tier from which the ranking is drawn.